**Q: I'm nervous about running a script against someone's Office storage. My understanding is that the Claude add-in export scripts can't change anything there. Is that correct?**

That is correct. The export scripts in the claude-for-msft-365-install plugin, `export-addin-data.sh` for macOS and `export-addin-data.ps1` for Windows, are read only. They read Office's storage and write only to the folder you name. They never modify, move, or delete anything in Office. Run with no arguments, a script just prints what it found, which lets you look before exporting:

```bash
./scripts/export-addin-data.sh
```

The folder you export to does need care, since it will contain sign-in credentials and connector tokens as well as conversation text.